**Do updated files trigger `efs-cases` messages, or only brand-new ones?**

*We're a platform running Claude models on Google Cloud with Enterprise Frontier Safeguards. Bucket notifications are configured for both review prefixes. I assumed we'd hear about a file just once, and that tickets would then open by themselves.*

Both assumptions need adjusting. On an Enterprise Frontier Safeguards (EFS) bucket with Pub/Sub notifications in place, any file under `review-cases/` or `review-notices/` publishes a message to the `efs-cases` topic when it is created and also when it is updated. Those prefixes cover Safety Cases to review and Safety Notices.

Alerts take one more step. Create a Pub/Sub subscription on `efs-cases` for your ticketing or on-call tool so that the messages reach a person. EFS is in beta, labeled Preview on Google Cloud.